**Limits of `ClaudeOrchestratorSessionsWaiting` and `ClaudeOrchestratorQueueWaitHigh` during an outage**

`ClaudeOrchestratorSessionsWaiting`, `ClaudeOrchestratorQueueWaitHigh`, and the orchestrator's sample alert rules read metrics that the orchestrator itself serves. In a Claude Code self-hosted environment (public beta on Team and Enterprise plans), the orchestrator is the optional process that starts on-demand runners as sessions queue. When it goes down, all of these Prometheus alerts stop firing within about 10 minutes, so none of them can be trusted to report the outage. Load `ClaudeOrchestratorAbsent` for that job, since it fires when no orchestrator in the namespace has been scraped for 5 minutes.